A minor protocol deviation, in the classification used by Anthropic's clinical-trial-protocol skill, is a departure from the protocol that does not affect safety, rights or data integrity. The skill, which drafts preliminary trial protocols in Claude Code, offers two examples. One is a minor documentation error. The other is a visit conducted outside its window, which counts as minor only if that is clinically acceptable.